**Why does the Enterprise Frontier Safeguards platform signup for Amazon Bedrock have me touching IAM federation? How is that related?**

Anthropic needs proof that the AWS account in your application really belongs to you, and AWS supplies that proof. Outbound identity federation is the setting that lets AWS give Anthropic this confirmation. That's why enabling it comes first, ahead of starting the application to become an Enterprise Frontier Safeguards (EFS) platform, meaning a company that offers EFS to its own customers. Run this in the AWS account you're applying with, using AWS CLI 2.42.0 or later:

```bash
aws iam enable-outbound-web-identity-federation
```

The Bedrock command that begins the application follows it.